**Which security rules apply to an MCP client or server?**

A developer who adds authorization to a Model Context Protocol (MCP) client or server has two sets of security rules to account for. One is the list of MCP-specific requirements in the 2026-07-28 authorization specification, which implementers MUST consider. Covering that list alone is not enough, because the same specification says implementers MUST also follow the general OAuth best practices. Those appear in OAuth 2.1 under Section 7, titled "Security Considerations".